`wait_20261101` is the type of the wait tool for async tools on the Claude Messages API. Claude calls it when it has nothing else to do or say until a slow tool's result arrives. It goes in `tools` beside ordinary custom tools, with the name `wait`. Its `max_wait_seconds` field is the longest single wait. The API tells Claude that value, but your own code has to enforce it. In Python:

```python
tools = [
    {
        "name": "run_tests",
        "description": "Run the test suite of one package. A run takes minutes.",
        "input_schema": {"type": "object", "properties": {"package": {"type": "string"}}, "required": ["package"]},
    },
    {"type": "wait_20261101", "name": "wait", "max_wait_seconds": 600},
]
```